**Message threads and `cache_control`**

Message threads are a Claude Platform feature, in beta, that ends the turn-by-turn resending of a conversation for as long as the thread lasts. The gain is a shorter time to first token. Cost does not fall, since the model goes on reading the entire conversation. For that reason `cache_control`, which applies prompt caching, should stay on every request made in a thread.